Checking the math more than one way, running sensitivities on the assumptions, asking another person to review the formulas, and keeping saved versions along the way are the four quality-control steps recommended for a discounted cash flow (DCF) valuation model. Their labels are "Cross-check calculations", "Stress test assumptions", "Peer review" and "Version control", and they come from the best practices of the dcf-model skill in Anthropic's financial-services GitHub repository.